Misinformation, objectionable content, and hate speech are examples of harmful output that people could generate with an AI system, and the list is open-ended, since other misuses are possible too. Anthropic names these risks when it explains its approach to user safety for Claude. Its stated expectation is that previously unseen kinds of potential harm will materialize as it opens up more ways of interacting with Claude.